**Q: Suppose a repository can't be read one morning. I believe Daily brief holds its place for that source instead of skipping ahead. Is that how it's written?**

Yes. In the Daily brief quickstart from Anthropic's anthropics/claude-quickstarts repository, every source has a bookmark that marks where it was last read. The run steps in `agents/daily-brief/agent.md` say that a source that fails keeps its bookmark and is named in the brief as unreadable, so you would see the failed repository called out in that morning's Slack post. The same step sets where reading begins: the agent is told to read each source from ten minutes before that source's bookmark, not from the bookmark itself.